A garden-planning app has just run its soil-sensor function, and the same reply from Claude also requested a web search that has no results yet. The developer wonders whether to fake a search result. On the Claude API, the search is a server tool left waiting so that client tools, which the app runs, go first. It gets no `tool_result`.

Keep the earlier messages, add the response's `content` unchanged as an `assistant` message, and add a user message holding only `tool_result` blocks, one per client `tool_use` block. Send the same `tools`, so the search stays defined. In Python, where `results` holds those blocks:

```python
messages.append({"role": "assistant", "content": response.content})
messages.append({"role": "user", "content": results})
response = client.messages.create(
    model="claude-opus-5-6", max_tokens=1024, messages=messages, tools=tools
)
```

Also return any `container` ID, and resend `mcp_servers` if the waiting block is `mcp_tool_use`. Requests enabling Resumable Messages (beta) follow that feature's steps.